**Worked example: how a skill improves in Notion**

This illustration follows a hypothetical marketing team using a Claude agent in Notion's External Agents feature, which runs on Anthropic's Claude Managed Agents. The team is invented. The mechanisms are those that Notion product manager Eric Liu described to Anthropic.

**Step 1: The skill records a style.** The team's agent has a skill for producing documents. Liu sees skills as being more about how something is done than about whether the agent can do it. His own example was PowerPoint, where the skill says "this is our flavor of PowerPoint. This is how we like it written." In the same spirit, the team's skill holds the way it likes its PDFs written.

**Step 2: A task is completed.** The agent finishes a PDF for a sales meeting. Liu said that many skills in Notion are basically auto-maintained: after a completed task, Claude identifies the lessons the agent can learn and feeds them into the skills as updates. For coding work, a merged pull request has the same effect.

**Step 3: A teammate responds.** Someone on the team says "this is a great PDF." By Liu's account, each such remark feeds into the skills, and so does a comment like "this is a great prototype."

**Step 4: The next task starts from updated skills.** Nobody on the team has rewritten anything by hand. Liu's claim about the result was that quality keeps improving without someone manually updating the knowledge base.